Someone who holds AWS credentials and wants a workspace removed from a telemetry destination's list sends a SigV4-signed `DELETE`. In curl, `--aws-sigv4` carries the region and `aws-external-anthropic`, `--user` carries the access key ID and secret access key, and two headers carry the session token and `$ANTHROPIC_AWS_WORKSPACE_ID`:

```bash
curl https://aws-external-anthropic.$AWS_REGION.api.aws/v1/organizations/telemetry_destinations/$DESTINATION_ID/workspaces/$WORKSPACE_ID \
    -X DELETE \
    -H 'anthropic-version: 2026-10-21' \
    --aws-sigv4 "aws:amz:$AWS_REGION:aws-external-anthropic" \
    --user "$AWS_ACCESS_KEY_ID:$AWS_SECRET_ACCESS_KEY" \
    -H "x-amz-security-token: $AWS_SESSION_TOKEN" \
    -H "anthropic-workspace-id: $ANTHROPIC_AWS_WORKSPACE_ID"
```

The workspace being removed is the `$WORKSPACE_ID` in the path. This is the Claude Platform on AWS form of Remove a Telemetry Destination Workspace.